A new turn can begin in an interactive Claude Code session even though nobody has typed anything. With a goal active and a subagent or background shell command holding it up, Claude Code v2.1.236 or later opens such a turn to have Claude review the running tasks once the review is due. In the case where the task has stopped and no result was reported, the request to Claude is to carry on toward the goal. These self-started `/goal` turns are known as idle check-ins, and non-interactive sessions do not get them.